To give readers a full account of a project done with AI help, an author covers five points. The author names the tasks the AI assisted with and identifies the tool, such as Claude. The author then describes what they reviewed and how they were involved overall, notes what they changed, and states who is responsible. Together these five points are the elements that belong in an AI diligence statement.